A resource fetched from a Model Context Protocol (MCP) server has two possible destinations in the Anthropic TypeScript SDK: an uploaded file or the body of a message. Uploading calls for `mcpResourceToFile`, while placing it among a message's content calls for `mcpResourceToContent`. Both beta helpers come from `@anthropic-ai/sdk/helpers/beta/mcp`, and `mcpClient` below is a connected MCP client.

```typescript
// As a file
const fileResource = await mcpClient.readResource({ uri: "file:///path/to/data.json" });
await anthropic.files.upload({ file: mcpResourceToFile(fileResource) });

// As message content
const resource = await mcpClient.readResource({ uri: "file:///path/to/doc.txt" });
await anthropic.beta.messages.create({
  model: "claude-opus-5-6",
  max_tokens: 1024,
  messages: [{ role: "user", content: [mcpResourceToContent(resource), { type: "text", text: "Summarize this document" }] }]
});
```